Claude 4.6 and later models, along with Claude Mythos Preview, reject assistant message prefill, where the last message in the request is a prefilled assistant message. The Claude API answers with HTTP 400 and this body:

```json
{
  "type": "error",
  "error": {
    "type": "invalid_request_error",
    "message": "This model does not support assistant message prefill. The conversation must end with a user message."
  }
}
```

Three replacements are available: system prompt instructions, `output_config.format`, or structured outputs on models that support it.